A platform lead at an insurance firm, Robert, heard that a proposal about tracing in the Model Context Protocol (MCP) had been finalized. His team operates several MCP servers, and he started sketching a migration plan in case the message format had changed.

The proposal does not call for a breaking migration. SEP-414 (created 2025-04-25, Final) documents existing conventions and is backward compatible. What it adds to the MCP specification is documentation: that OpenTelemetry trace context in `_meta` uses the keys `traceparent`, `tracestate` and `baggage` with W3C value formats, a non-normative example, and a note on why these keys are an exception to DNS prefixing.

Robert should keep in mind that SEP-414 does not reflect protocol changes made after it was finalized. For those, the current MCP specification and its changelog are the place to look.